**Multiple-choice reformatting for automatable evals**

Multiple-choice reformatting is a common tactic named in the Claude Cookbook recipe "Building evals" (March 3, 2024) for making an eval, a scored set of test prompts for Claude, gradable automatically. It belongs to a broader recommendation: structure questions so that their grading can be automated. The recipe attaches a condition, which is that the restructured questions must still stay true to the task. It notes that clever design is often all that separates you from an automatable eval.